Muumuu Domain, also written MuuMuu Domain and ムームードメイン in Japanese, is a domain registration service operated by GMO Pepabo, Inc. (GMOペパボ株式会社). GMO Pepabo lists a plugin for the service in the Claude marketplace under the name MuuMuu Domain. The listing describes the plugin in both Japanese and English and carries an "Add to Claude" link.